Scores and the words behind them are stored separately in an eval made with `/claude-api build-eval`. The score for a case can be a bool, a number or a dict mapping metric ids to numbers, and it goes in `grade` on the case's `results.jsonl` row. Text from a judge model's rubric has its own slot next to it, keyed by metric id with string values. That optional slot is named `explanation`, and its shape is `{metric_id: str}`.